In a 40-hour week, 18.7 hours of capacity per developer is the equivalent of a 46.7% time saving, the average that software engineering teams at four U.S. organizations reported from using Claude Code. The figure is an average across those four organizations, as reported by their teams. It comes from IDC's study sponsored by Anthropic, titled the IDC Business Value Solution Brief for Claude Code.